**Q: First time using Claude Tag programmatically. Which call sets up a Slack channel, and can I configure the channel in the same request?**

Use the Set Up Slack Channel endpoint of the beta Claude Tag API:

```
POST /v1/organizations/claude_tag/slack_channels
```

It sets a Slack channel up for Claude Tag and returns the channel along with its identifier. You can configure it in the same call by sending `settings`, which is optional. When sent, `settings` is applied the way an update to the channel applies it. Because the request is a change, the API key needs the `write:claude_tag` scope.